**How to move an advisor setup from the Claude API to Google Cloud**

This checklist is for a team that already uses the advisor tool on the Claude API and wants to run it on Claude Models on Google Cloud (Anthropic managed). The advisor tool pairs a fast executor model with a higher-intelligence advisor model that the executor consults for guidance while it works.

1. **Check which API your code uses.** Google Cloud lists the advisor tool in beta for the Messages API alone. If your advisor is set through Claude Managed Agents, as `advisor` in the agent's `multiagent` block, that route isn't listed for this platform. The Messages API form is a tool of type `advisor_20260301` in the request's `tools`.

2. **Look for Claude Mythos Preview.** The Claude API supports it with the advisor tool, but the Google Cloud list leaves it out. The Mythos models listed for Google Cloud are Claude Mythos 5.2, Claude Mythos 5.1 and Claude Mythos 5. The Fable models are Claude Fable 5.2, Claude Fable 5.1 and Claude Fable 5.

3. **Confirm any Sonnet or Haiku model.** Four Sonnet versions are supported on Google Cloud: Claude Sonnet 5.6, Claude Sonnet 5.5, Claude Sonnet 5 and Claude Sonnet 4.6. The two Haiku versions are Claude Haiku 5.5 and Claude Haiku 4.5.

4. **Keep the beta header.** Messages API requests that use the advisor tool need `advisor-tool-2026-03-01`. Beta headers open access to experimental features and new model capabilities before those join the standard API, and the advisor tool is still in beta.